Loading tokens as well as dollars for each claude.ai project into your own systems takes two requests with identical parameters. The first goes to the cost report of the Usage and Cost Analytics API, and the second goes to its usage endpoint. Parsing code has to change one field: where a cost row carries `cost`, a row from the usage endpoint carries `usage` (C# and Go: `Cost` and `Usage`). Grouping either request by project or project tag is a beta feature for Claude Enterprise organizations.